**PR Steward's approval and merge limits: hosted sessions only**

PR Steward, which pushes commits to GitHub pull requests, has limits on approvals and merges, but they are described for Anthropic-hosted sessions only. A self-hosted environment carries a risk that those limits don't address. There, Claude can reach GitHub directly with any GitHub credential that a session can read. Anthropic's service can't refuse an approval that is made by that route, and GitHub can count it toward the approvals that you require.